Suppose an audit of sandbox code finds a Claude API call that returns no error, and a teammate proposes leaving it where it is. In a Claude Managed Agents (beta) cloud sandbox with `limited` networking, that conclusion can be wrong: a working call might still have to be moved out. The reason lies in how the Claude API restrictions on limited sandboxes take effect, with some of their errors reaching sandboxes in stages.